**Where `ToolError` and `BetaURLContext` live**

`ToolError` and `BetaURLContext` are the two names a URL policy needs in Claude's browser toolset (beta): the first refuses a URL, the second types the context argument. Python splits them across two modules, `anthropic.tools` and `anthropic.tools.browser`.

```python
from anthropic.tools import ToolError
from anthropic.tools.browser import BetaURLContext
```

The TypeScript SDK exports both from a single path, `@anthropic-ai/sdk/helpers/beta/toolsets`, where `BetaURLContext` is imported as a type.